Four tools give Claude its access to iMessage on a Mac: `send_imessage`, `search_contacts`, `read_imessages` and `get_unread_imessages`. A tool here is a named action that an extension makes available to Claude. This set of four belongs to Read and Send iMessages, listed in the Claude marketplace on claude.com for sending, reading and managing messages through Apple's Messages app.